A data engineer lets Claude Code work in auto mode while he reviews a pull request. He comes back to find a tool call denied, with the reason `a hook changed this call's input after the model wrote it`. He assumes the command looked risky, but the cause is different.

In auto mode, a server-side classifier reviews tool calls. Here a hook altered the call's input after that review had happened, so the review no longer covers what would actually run, and Claude Code refused the call.

Three kinds of hook can be responsible: a mod's `tool.call` hook, a mod's `turn.step` hook, or a `PreToolUse` hook configured in settings. The message doesn't identify which one made the change, so he has to look at both his loaded mods and his settings hooks to find the one that rewrites tool input.